# Web access in Claude for Government

Tenant administrators and organization owners manage Claude for Government from the **Config** page of the admin portal. Its Integrations category gathers the tool and connector cards and related settings, which cover connectors, plugins, and the tools Claude can use. Four of those settings govern the web, and all four apply to Claude Desktop and Claude Code.

Searching and fetching are separate abilities with opposite starting points. **Web search** lets Claude search the web, and it starts off. An administrator who turns it on is asked to acknowledge a short description of how search works. **Web fetch** lets Claude retrieve web pages, and it starts on.

Each ability has a companion approval setting, and these defaults are opposite as well.

| Ability | Default | Approval setting | Default |
| - | - | - | - |
| **Web search** | Off | **Require approval for each search** | On |
| **Web fetch** | On | **Require approval for each fetch** | Off |

With **Require approval for each search** on, every use of web search needs approval. Switching it off hands the choice to each member, who can approve searches one at a time or allow them automatically.

**Require approval for each fetch** demands approval every time Claude uses web fetch. In its default off state, the behavior depends on where the member is working. Fetches in Chat and Cowork run without asking, while Code sessions follow Claude Code's usual permission rules. Members on Claude Desktop 5.11492.0 or later keep a personal control in that state: they can set **Web fetch** to Always ask or Blocked for themselves.